Close calls keep appearing in the eval for a job-posting writer on the Claude API. One cheap configuration squeaked past the required score and another missed it by a sliver. The developer has been accepting each result as final.

The model × effort cost walk treats both as unsettled when they fall within the noise bar of the quality floor. The floor is the pre-registered score to clear, and the noise bar comes from repeated runs of the baseline. A narrow pass needs n >= 2: the cell gets a second run before it becomes the incumbent and before c*, the cost to beat, moves. A narrow fail is re-tested before the walk steps right to higher effort because of it. The developer therefore queues one more run for each of the two borderline configurations.